**Why old Haiku prompts need rereading**

If an application wants a particular kind of output, such as a longer explanation, the prompt should say so outright. That is the thing to look for when rereading prompts carried from Claude Haiku 3.5 or Claude Haiku 3 over to Claude Haiku 5.5. The review is part of the migration because explicit direction is needed by Claude 4 and later models, whose style is more direct and more concise.